# Decision Guide: Answering the "New permissions required" Prompt in Claude in Chrome

Some websites require your approval for every action that Claude in Chrome takes. When you navigate to one of them, a prompt titled **New permissions required** appears in the extension side panel, Claude Cowork, or Claude Code. Claude asks for permission there before it accesses the page or takes any action. Claude in Chrome is available on paid plans (Pro, Max, Ultra, Team, and Enterprise).

The prompt gives you three choices.

| Option | Scope | What happens next |
|---|---|---|
| "Allow this action" | One action | Claude asks again for its next action on the site |
| "Always allow actions on this site" | Ongoing, for this website | Claude can take multiple actions without asking each time |
| "Decline" | The requested action | Claude is prevented from taking it |

**Choose "Allow this action" when you want to see each step.** It is the safest option when using the extension, since you can review and approve every one of Claude's actions. The cost is a new request each time Claude wants to do something else on that site.

**Choose "Always allow actions on this site" only for a site you completely trust.** You get fewer interruptions, but the grant carries a risk: Claude may take unintended actions across the website once it has this permission. If your trust in the site is less than complete, use single-action approval instead.

**Choose "Decline" when you don't want the action to happen.** Claude is stopped from taking it, and you then have two ways forward. You can try a different approach to the task, or you can skip the task.